Node 24 runs the experimental MXC backend of the Anthropic Sandbox Runtime (srt) on Windows, whereas Bun does so only with a build whose `fs` streams accept `windowsHandle`. The backend depends on an SDK that can be supplied in two ways. An embedder that bundles it gives `initialize()` an object holding the SDK's `probe()` and `spawn()` under the `windowsMxcSdk` option, which means srt does not resolve the package. Otherwise the user installs the optional peer dependency, which requires Node 24 or later: `@microsoft/mxc-sdk`.